Preparing a monthly or quarterly profit and loss statement (P&L), or closing the books, is the occasion for a skill in the Finance plugin for Claude that produces income statements, balance sheets and cash flow statements. Period-over-period comparison and variance analysis come with them. The skill is named `financial-statements`, and its results need checking by qualified financial professionals before they appear in reporting or filings.